**Q: Is "test my app and tell me if it's broken" enough of an instruction for computer use, or should I write more?**

Write more. When you direct Claude's computer use feature, which lets Claude operate a desktop environment, three guidelines apply to your instructions:

- Be specific about what Claude should test or accomplish.
- Provide clear success criteria for each task.
- Break complex workflows into smaller, manageable steps.

For a React @-mention autocomplete component, a specific instruction would be: verify that typing "Did you read @" displays autocomplete options. It names the exact input and the result that counts as success. Pressing Enter and pressing backspace then become separate test cases, each with its own expected outcome.